A new hire at an event-ticketing startup backs out before her first day. The company's offboarding job, written in Python, searches Claude Enterprise for her address, finds nothing and marks the task done:

```python
client = anthropic.Anthropic()

users = client.organization.users.list(email="departing@example.com")
```

The empty result has a simple cause. She was invited but never joined, and the Admin API's member lookup returns no member for a person who had not yet joined. What remains is her invite. The job needs a second branch: when no member comes back, list the organization's invites and withdraw the one for her that is `pending`.

On plans with a finite seat pool, a `pending` invite holds a seat, and withdrawing it frees that seat. Invite `GET` endpoints need the `read:members` scope, and invite `POST` and `DELETE` endpoints need `write:members`, on an Enterprise Admin API key.